A script that answers Safety Cases by writing files needs a different path on each cloud provider in the Enterprise Frontier Safeguards beta. For a Google Cloud Storage bucket created with the Claude Console's Terraform file, the organization ID comes first: `<organization ID>/review-responses/<case_id>.json`. Amazon S3 has no such prefix and uses `review-responses/<case_id>.json`. The right location alone isn't enough, since only a file that follows the rules for a valid file counts. Anthropic calls this file the response file for the Safety Case, the flagged activity under review.